**Q: I came across Lifesight while browsing the Claude marketplace. What kind of product is it?**

Lifesight is a marketing measurement product with a listing in the Claude marketplace on claude.com. In that listing, the company calls itself an agentic marketing measurement platform. It brings together two methods: Marketing Mix Modeling, usually shortened to MMM, and Causal Attribution. Lifesight says that the pairing is meant to measure incremental marketing ROI (return on investment), forecast outcomes and optimize budgets, and that it helps teams understand that incremental return and make confident budget decisions. Those descriptions are Lifesight's own account of what the platform does.